**Q: Filling in the model field for a Claude API call. Do I write "mythos-5", "claude-5-mythos", something else?**

Neither of those. On the Claude API, the model ID for Claude Mythos 5 is:

```
claude-mythos-5
```

Getting the string right is only half of what you need. Claude Mythos 5 is restricted to organizations that have been verified through one of Anthropic's verification programs, and the ID works only for them. If your organization hasn't been verified, it has to apply to the program that covers its use case, for example the Cyber Verification Program. Once verification is in place, `claude-mythos-5` is the value to send on the Claude API.